**Our CFO keeps asking for the latest variance numbers and my emailed doc is stale within days. Can Claude Cowork give her something that stays current?**

Yes. A document is a snapshot, but Claude Cowork can publish the same view as an artifact that reads the actuals through a connector (Cowork's direct link to one of your systems). The artifact becomes a link she can open any time, and it shows the latest numbers on each opening. Ask for it like this:

```
Publish that variance analysis as an artifact for leadership. Have it read the actuals through a connector so it shows the latest numbers each time it opens.
```

Tell her one thing in advance: everyone who opens the artifact connects their own account.